**Resizing or restyling conversation text for Claude Code in VS Code**

On VS Code 1.104 or later, two settings govern how the conversation text and the prompt box look in the Claude Code chat panel. To make that text larger or smaller, with code blocks and tool output scaling along, enter a value in pixels for `chat.fontSize`. To show that text in another font, change `chat.fontFamily`. VS Code's built-in chat picks up these chat font settings too.